**`description` on a Plugins API plugin may come from a skill**

`description` on a Claude Enterprise Plugins API plugin object does not always hold the manifest's text. It can instead be the full `description` of one of the plugin's skills. In that case it can run past 500 characters, the limit for a description in an uploaded manifest. It can also differ from what `.claude-plugin/plugin.json` says in the files downloaded for that version.